The corporate-legal cold-start interview, a setup skill in Anthropic's anthropics/claude-for-legal repository, tailors its follow-up questions to the user's practice setting. A midsize or large firm user is asked about the approval chain, billing thresholds and who signs off above them. An in-house user is asked about the escalation matrix, who the GC/CLO (general counsel or chief legal officer) is, and when something goes to the business. A government, legal aid or clinic user is asked about supervision structure and any restrictions on their practice.